A marketing operations lead wants copywriters, none of whom has a GitHub or GitLab login, to use her team's Claude Code plugins. She serves `marketplace.json` from a web address. The writers add the catalog successfully, yet one plugin refuses to install.

Users without a git-host account can add a marketplace served as a `marketplace.json` URL or from a shared directory; a `directory` marketplace on a shared filesystem needs only read access to the path. They can install only the plugins whose entry sources they can also reach. The failing entry points at a private `github` repository, which Claude Code fetches with non-interactive `git`, so it fails for anyone lacking access. She can switch that entry to a source needing no account, such as an `archive` zip or a public git repository given as an `https://` URL.